**List Plugin Shares (Claude API, beta)**

List Plugin Shares is a beta endpoint of the Claude API that lists the shares the owner of a member-owned Plugin has given, most recently granted first. A share can go to one of three recipients: every member of the organization, an RBAC (role-based access control) Group, or one member.

```http
GET /v1/organizations/plugins/{plugin_id}/shares
```